**Built-in browser or Claude in Chrome?**

*What's the difference, and which should I pick?*

Pick by the kind of work. The built-in browser comes with Claude Desktop and suits work you want to hand off. It needs no setup, and it uses the accounts you sign in to inside it or import.

Claude in Chrome is an extension that lets Claude work in your own Chrome browser. It suits a page you already have open and uses the accounts you're already signed in to there. Its setup step is installing the extension.

For example, comparing delivery times across three suppliers' sites fits the built-in browser, while summarizing a report that's open in one of your Chrome tabs fits Claude in Chrome.